An auditor who wants to know which person ran a Claude Code session can't rely on `user.id` in every setup. With a direct API key, Amazon Bedrock, Google Cloud's Agent Platform, or Microsoft Foundry as the authentication path, that OpenTelemetry attribute points to an installation and nothing more. Claude apps gateway sessions that signed in with `/login` carry user identity already. For the API key and cloud provider cases, the fix is a per-user value in the managed settings file, combined with team attributes if there are any, under the variable `OTEL_RESOURCE_ATTRIBUTES`.